A non-null `cache_miss_reason` in the `diagnostics` field of a Claude API response does not always identify a divergence. For `model_changed`, `system_changed`, `tools_changed` and `messages_changed`, it marks the first point at which the request differs from the previous one. For `previous_message_not_found` and `unavailable`, cache diagnostics produced no comparison at all. The `type` has to be inspected before the reason is read as a finding about the request.